Rafael is a freelance web developer who wants his TypeScript agent to list the files in a client project. He copied an example, kept the sample folder path, and the file server never started, because that folder does not exist on his laptop.

With the Claude Agent SDK, a local filesystem server for the Model Context Protocol (MCP, the open standard for connecting agents to tools) is started from code with a `command` and `args` entry in `mcpServers`. These lines belong in the `options` passed to `query()`:

```typescript
mcpServers: {
  filesystem: {
    command: "npx",
    args: ["-y", "@modelcontextprotocol/server-filesystem", "/Users/me/projects"]
  }
},
allowedTools: ["mcp__filesystem__*"]
```

The path in `args` has to exist for the server to start. Rafael replaces `/Users/me/projects` with his session's working directory. The `allowedTools` wildcard permits all tools from the `filesystem` server.